Before moving a fitness app's data-import agent from `claude-sonnet-4-6` to `claude-opus-5-5`, its developer wants to know whether the agent's commands can keep running on the company's own servers. A later move from the Claude API to AWS is also planned.

Neither change removes the feature. Claude Managed Agents self-hosted sandboxes, which execute tool calls on infrastructure you control, are in beta on every model. On both the Claude API and Claude Platform on AWS, they are available in beta through the Managed Agents API for all models. The model is configured on the agent, not the environment, so the swap is made there.

The AWS move does change worker authentication. On Claude Platform on AWS, the worker uses AWS IAM (SigV4) or an API key generated in the AWS Console, and environment keys from the Claude Console don't work.